**The MCP `2026-07-28` compatibility matrix**

The compatibility matrix in Model Context Protocol (MCP) revision `2026-07-28` gives the expected outcome for every pairing of client and server era. The eras are modern (`2026-07-28` and later, per-request `_meta`), legacy (`2025-11-25` and earlier, `initialize` handshake) and dual-era (both). Two of the nine combinations fail: a modern client with a legacy server, and a legacy client with a modern server. All pairings with a dual-era client or a dual-era server work.